**Why a logged Compliance API URL shows `claude_gen_file_redacted`**

Generated file IDs do not appear as sent in the Claude Compliance API's log of its own requests. Where a request URL contained a `claude_gen_file_` ID, the record shows `claude_gen_file_redacted.{chat ID}.{hash}` instead, with the hash being the SHA-256 of the entire ID in hex. Either the hash alone or both trailing parts are omitted if they cannot be read from the submitted ID. The rest of the URL, including any query string, is kept. This substitution happens in the `url` field of the `compliance_api_accessed` activity, returned by `GET /v1/compliance/activities`.